**Finding out which members a Plugin is for**

The question of which members an organization-owned Plugin is meant for is answered, on the Claude platform, by that Plugin's installation settings. They can be read with `GET /v1/organizations/plugins/{plugin_id}/installation_settings`, and the setting created most recently leads the response. This endpoint of the beta organization Plugins API is called List Plugin Installation Settings.